# Choosing an answer to an MCP elicitation in Claude Managed Agents on Amazon Bedrock

An MCP server sometimes needs a person to act, such as signing in or giving consent at a link, before a tool call can finish. MCP calls this an elicitation. Claude Managed Agents on Amazon Bedrock (beta) reports it as an `agent.mcp_elicitation` event, but only on a session that a person created and whose agent names a gateway that takes the person's token. Your application replies with a `user.mcp_elicitation_response` event, and its `response.type` takes one of three values.

| What happened | `response.type` | Effect on the waiting tool call |
|---|---|---|
| Your application has completed the consent | `accept` | The service makes the call again |
| The person already gave the same consent at a different link | `accept` | The service makes the call again |
| The person needs a new link | `accept` | The service makes the call again |
| The person said no | `decline` | Ends with an error result |
| The person left without choosing | `cancel` | Ends with an error result |

Before sending `accept`, weigh two consequences. First, the repeated call uses the same input as the original, so any change that the first call already made can happen twice. The repeat gets no second `agent.mcp_tool_use` event. It is skipped altogether, with an error result, if the tool is by then removed or disabled or the `mcp_servers` entry of that name has changed.

Second, `accept` is not proof of consent. Only the MCP server knows whether the consent succeeded, and it can ask again with a new `agent.mcp_elicitation`. A new link arrives only in that way.

`decline` and `cancel` have the same effect on the call, so pick between them by what the person actually did.